**Q: I'm new to estimating. What shapes do quote requests show up in, according to Claude for Manufacturing?**

The customer-inquiry-intake skill in the Claude for Manufacturing plugin lists five ways a request for quotation (RFQ) arrives, and it says an estimator might get all five in one week:

1. A PDF drawing package with "can you do this?" in the email body.
2. A spreadsheet of line items with no drawings; the skill's example has 40 lines.
3. A customer portal export with fields in an unfamiliar order.
4. A phone photo of a marked-up print.
5. A forwarded email thread with the requirement buried in it, such as in the fourth message down.

The skill gives Claude separate handling instructions for each of the five formats.